**Reading a grader's reasoning from a trace**

To learn why the grader reached its result in a Managed Agents outcome evaluation, check `anthropic.session.outcome_evaluation.explanation`, a plain-text attribute marked as Content. The outcome under evaluation is identified by `anthropic.session.outcome.id`, and the integer `anthropic.session.outcome_evaluation.iteration` tells which iteration it was. Token usage comes from the four `gen_ai.usage.*` attributes. All of these live on the same OpenTelemetry span from the Claude API, `anthropic.session.outcome_evaluation`.